# Troubleshooting: an MCP connector is missing from a Claude Code cloud session

**Symptom.** You enabled an MCP connector on a Claude Code cloud session or scheduled task, and the session started without it.

**Check which kind of environment the session uses.**

*Your own environment.* Enabled connectors work here with nothing added to **Allowed domains**, because Anthropic's servers carry the connector traffic. Turning off connectors you don't need is how you limit the tools that Claude can reach.

*A shared environment* (one that an Owner on a Team or Enterprise plan shares with the organization). Sessions can start without connectors whose hosts aren't listed when either of these is true:

- The environment's network access is set to **None**.
- The environment was saved, at any time, at **Limited** with the **Allow package managers** checkbox cleared.

**Fix for a shared environment.** Ask an Owner to make the change, since shared environments open read-only in the environment dialog:

1. Open the **Cloud environments** page in admin settings and edit the environment.
2. Select **Limited** network access.
3. Add the host of the connector's server URL to the **Allowed domains** field.

**Then start a new session.** The connector reaches sessions that start after the change.

Connector timing differs from the timing for ordinary requests. When the network access of an Anthropic-hosted environment is changed, running sessions pick up the new setting within roughly a minute for what commands like `curl` send through the agent proxy. If such a request is still blocked once that minute has passed, the remedy is also a new session.